A podcast production tool needs a reusable bundle of show-notes instructions. The developer's first draft labels it `Claude_ShowNotes`, leaves the summary blank, and considers wrapping a later summary in `<summary>` tags.

The bundle is a custom Agent Skill for the Claude API, and the YAML frontmatter of its `SKILL.md` file has fixed rules. The `name` holds at most 64 characters, drawn only from lowercase letters, numbers and hyphens. It cannot contain XML tags or the reserved words `anthropic` and `claude`. The draft label breaks the rules with capitals, an underscore and a reserved word. The `description` must be non-empty, no longer than 1,024 characters, and free of XML tags, which rules out both the blank and the wrapped version. This frontmatter meets every requirement:

```yaml
---
name: show-notes
description: Writes podcast show notes with timestamps, guest bios and links.
---
```